**`CredentialCreateParams.builder()`: `displayName` plus `auth`**

`CredentialCreateParams.builder()` builds the request that puts an MCP OAuth credential into a Claude Managed Agents vault (beta) with the Anthropic Java SDK. `displayName` labels the credential, for example "Alice's Slack". `auth` receives a `BetaManagedAgentsMcpOAuthCreateParams` carrying the MCP server URL, access token, expiry and refresh settings. The finished params go to `credentials().create` after the vault ID.

```java
var params = CredentialCreateParams.builder()
    .displayName("Alice's Slack")
    .auth(BetaManagedAgentsMcpOAuthCreateParams.builder()
        .mcpServerUrl("https://mcp.slack.com/mcp")
        .accessToken("xoxp-...")
        .expiresAt(OffsetDateTime.parse("2026-04-15T00:00:00Z"))
        .refresh(refreshParams) // a BetaManagedAgentsMcpOAuthRefreshParams
        .build())
    .build();

var credential = client.beta().vaults().credentials().create(vault.id(), params);
```